**Worked example: one developer and the Anthropic SDK for Rust contributor agreement**

Suppose a developer has signed the Individual Contributor License Agreement v2.2 for the Anthropic SDK for Rust, a project owned and managed by Anthropic, PBC. The agreement is the file CLA.md in the repository anthropics/anthropic-sdk-rust. She has two things to send: a bug fix that she wrote herself, and a helper function that a friend wrote.

*The bug fix.* This is her original work, intentionally submitted for inclusion in the SDK, so the agreement treats it as a Contribution. Later a user asks her for help with the changed code. Section 6 (Support and Warranties) leaves the decision to her, because she is expected to provide support only as far as she wishes. Helping for free, helping for a fee and declining to help are all permitted.

*The helper function.* Her friend's code is not her original creation, so section 7 (Third-Party Work) applies. She may still submit it to Anthropic, provided that it goes separately from her bug fix. She identifies the complete details of its source and of every license or other restriction she personally knows about, such as related patents, trademarks or license agreements. She also marks it conspicuously as "Submitted on behalf of a third-party: [named here]", with her friend named in the bracketed place.

*A later discovery.* Imagine she then learns that her employer holds rights in the bug fix and has given no permission, waiver or Corporate CLA. That would undercut her section 4 representation that she is legally entitled to grant the license. Section 8 (Notification) governs this case: she has agreed to notify Anthropic of any facts or circumstances she becomes aware of that would make her representations inaccurate in any respect, so she reports it.